Pointing a second enabled endpoint at an address that another enabled endpoint already uses is not allowed in Claude API organization webhooks, which are in beta. For example, if an enabled endpoint has `https://example.com/anthropic-webhooks`, a request that would give a second enabled endpoint that same URL fails. The status returned for this shared-URL case is `409`.